**No CMEK for us. Which parts of EFS storage setup drop out?**

If your platform isn't bringing its own encryption key to Enterprise Frontier Safeguards (EFS, beta) for Claude models on Google Cloud, skip creating the Cloud KMS key, granting access to it, and registering it. You still tell Anthropic which buckets to use. Call the data controls API with the number of the project that calls Claude and the `storage` argument, and omit the customer-managed encryption key (`cmek`) settings. In Python, signed in with admin access (a Console Admin API key can't save buckets):

```python
client = anthropic.Anthropic()

controls = client.beta.organization.providers.google.projects.data_controls.update(
    "123456789012",
    storage={
        "type": "enabled",
        "buckets": {
            "global": {
                "project_number": "BUCKET_PROJECT_NUMBER",
                "bucket_name": "YOUR_BUCKET_GLOBAL",
            },
        },
    },
)
```

Take the bucket name and its project number from Terraform's output.